An on-call engineer sees a mix of status codes coming from the company's Zoom chat bot and wants to know what each one means. The bot follows the basic webhook handler in the Team Chat guide of the Zoom plugin, a partner-built Claude plugin. In that handler, an event the `switch` does not recognize is logged and still answered as a success:

```javascript
default:
  console.log('Unsupported event:', event);
  return res.status(200).json({ success: true });
```

Errors go to a `catch` block:

```javascript
if (error.message.includes('signature')) {
  return res.status(401).json({ error: 'Invalid webhook signature' });
}
return res.status(500).json({ error: error.message });
```

A 401 means the error message mentioned 'signature', which covers both missing signature headers and a mismatched signature. A 500 is any other error and returns that error's message. A 200 with `{ success: true }` can mean the event was unsupported, so the logs are where that shows.